An event-catering platform has a menu-planning agent whose definition names a separate costing agent. Nobody has touched the costing agent in a long time. The menu planner's own model is current, yet creating a session with it now returns a 400 error.

Claude Managed Agents (beta) lets one agent list other agents. When a listed agent uses a model that has been retired, session creation fails with a 400 error for the agent that lists it. The costing agent's retired model is what blocks the menu planner.

The repair takes two updates in order. First, the developer moves the costing agent to a supported model, which gives it a new version. Second, she updates the menu planner so that its list references that new version, because a listing agent keeps the old version until it is changed. The menu planner gets a new version too, so its pins and scheduled deployments need moving.